**Q: Choosing a key for the Anthropic Terraform provider: workspace-scoped Developer API key, or an organization-scoped service account key? How do they differ on workspaces?**

A workspace-scoped Developer API key settles the question itself: the provider acts in the workspace that the key is scoped to. Setting `workspace_id` in the provider block only checks that.

An organization-scoped key, whether personal or service account, depends on the block. Leave `workspace_id` out and the provider treats the key as an organization-level credential. Set it and the key acts in the named workspace, provided it can use that workspace; otherwise the provider stops with an error. With `workspace_id` set, the key can also manage the organization resources that accept it.